**Letter to a new teammate: the two cost commands in the Claude API skill**

You asked which command to reach for when our agent's bill comes up. The Claude API skill has two that are easy to confuse.

`cost-optimize` is the one that produced a caching setup in Anthropic's tau2-bench retail work. The benchmark's public harness, as shipped, resent the entire conversation uncached on every turn. An earlier `cost-optimize` run produced the cache breakpoint configuration for it, and both `hillclimb` searches then ran with that caching on.

`hillclimb` is a measured search. It tries candidates such as an effort level, another model or a prompt edit, and scores them on an evaluation set. Starting it commits you to nothing: it asks four questions, lays out a plan, and spends no money until you approve.

Read that plan for what stays still. In Anthropic's first search, the user simulator, grader, caching, temperature and tasks were all left unchanged, and only effort, model and prompt moved. The fourth question also sized the work, opening with:

```
One pass over the full set is 114 cases x 1 rep on claude-opus-5, roughly 22 minutes.
```

After approval, each round has one proposed change and a run over the full set. A better number is not sufficient for the change to stay, because the usage data also has to show the mechanism that the search predicted. When three consecutive rounds bring nothing, the search stops and reruns the winner on fresh runs to confirm it.